Recurring tasks in a Code session, such as `/loop`, got a longer lifetime in third-party (3P) deployments with Claude Desktop v6.28899.6 (2026-11-20). New ones run for up to 30 days, where the earlier limit was 7. On an SSH host, these tasks can keep using the organization's provider even with the app closed. Setting `scheduledTasksEnabled` to `false` turns off all scheduled tasks, and it takes effect from each session's next start.